# Design note: where Claude Code validates header values

**What is checked.** Before sending a request, Claude Code looks at the values it is about to place in HTTP request headers. Three kinds of character fail: line breaks, NUL bytes, and characters above `U+00FF`, a range that includes curly quotes and zero-width spaces.

**What a failure does.** Claude Code halts the request locally, so nothing is sent to the API. The error it shows identifies the environment variable or setting that supplied the value.

**How much the error says about the character.** Only well-known invisible or typographic characters are identified by name. A byte-order mark, a zero-width space and a curly quote are examples. Other characters get the generic label `a non-ASCII character`.

**Which routes are covered.**

| Route | Check runs before sending? |
| :- | :- |
| Claude API, directly | Yes |
| Through an LLM gateway | Yes |
| Third-party cloud provider such as Amazon Bedrock | No |

A team that uses Claude Code on Amazon Bedrock should therefore not expect this check to catch a malformed value ahead of the request.

**What is validated elsewhere.** The `apiKeyHelper` setting names a command that Claude Code runs to get an API key. That output is validated at the moment the script runs, so it never arrives at the header check. If the script prints something an HTTP header can't carry, the user sees `Your apiKeyHelper script is failing` instead of an invalid header message. A working helper prints only the key to stdout, as a single token of printable ASCII up to 16,384 characters, and exits with code 0.